**Code review: a follow-up request that loses part of Claude's turn**

A pull request adds tool support to a service that posts JSON to the Claude Messages API without an SDK. The reviewer asked for the logged bodies, since reading them shows exactly what the code sends. The first response from `claude-opus-5-6` held a thinking block with empty text and a call to `get_weather` with the ID `toolu_01T1x1fJ34qAmk2tNTrN7Up6`. The logged second request contained only `model`, `max_tokens` and this `messages` value:

```json
[
  { "role": "assistant", "content": [
    { "type": "tool_use", "id": "toolu_01T1x1fJ34qAmk2tNTrN7Up6",
      "name": "get_weather", "input": { "city": "San Francisco" } },
    { "type": "tool_result", "tool_use_id": "get_weather",
      "content": "Morning fog, then sun. High of 64°F, wind 15 mph." }
  ] }
]
```

**Comment 1.** The `tools` array and the user's original question are missing. The second request repeats the whole first request before adding anything new.

**Comment 2.** A filter dropped the thinking block because its text was empty. That block is required during tool use, so restore it with its `signature`.

**Comment 3.** The `tool_result` block sits in the assistant turn. It belongs in a `user` message after the assistant message.

**Comment 4.** `tool_use_id` holds the tool's name. A `tool_use` block carries `type`, `id`, `name` and `input`, and the result must repeat the `id`.

Corrected `messages`, sent alongside the original `model`, `max_tokens` and `tools`:

```json
[
  { "role": "user", "content": "What should I pack for Lands End today?" },
  { "role": "assistant", "content": [
    { "type": "thinking", "thinking": "", "signature": "EosnCkYICxIMMb3L" },
    { "type": "tool_use", "id": "toolu_01T1x1fJ34qAmk2tNTrN7Up6",
      "name": "get_weather", "input": { "city": "San Francisco" } }
  ] },
  { "role": "user", "content": [
    { "type": "tool_result", "tool_use_id": "toolu_01T1x1fJ34qAmk2tNTrN7Up6",
      "content": "Morning fog, then sun. High of 64°F, wind 15 mph." }
  ] }
]
```